CLIENT is the OpenTelemetry span kind on each request span that the `anthropic` SDK emits, because the span is the SDK's view of an outbound request. The Claude API emits its own span for the same request, with the same name and kind SERVER. Once that span reaches your backend, it sits directly under the CLIENT span. SERVER spans are available on the Claude API only and are delivered through a destination (your backend's OTLP HTTPS endpoint and auth header) registered in the Console. Both halves are in beta.